**Q: Where do Claude Code subagents live, and how do I get my teammates using the one I wrote?**

A subagent, a scoped helper that runs inside one Claude Code session, is defined in a Markdown file in the `.claude/agents/` directory. Each definition has three things: a name, a description of when to use it, and the tools it may touch. The top of `.claude/agents/verifier.md` might look like this:

```markdown
---
name: verifier
description: Runs the app and checks the change works before the session reports done
tools: Bash, Read
---
```

The subagent's instructions follow below the second `---` line. To share it, check the definition into Git. Once the files in `.claude/agents/` are in the repository, the whole team shares the same subagents.